Engineers who prefer a shell to a browser need only a policy file and a region to produce a key for CMEK (customer-managed encryption keys) on Claude Platform on AWS. The policy is read from `key-policy.json`, the region goes where `<REGION>` appears, and the key's ARN comes back as `KeyMetadata.Arn`. The AWS CLI call that does this is `aws kms create-key`:

```bash
aws kms create-key --region <REGION> --description "Anthropic CMEK" --key-usage ENCRYPT_DECRYPT --policy file://key-policy.json
```